**Q: I'm the person on my team who knows our old system best. What will the code-modernization plugin's preflight want to hear from me?**

Check 0 of `modernize-preflight` asks exactly five questions whose answers aren't in the code, and "don't know" is acceptable for any:

1. **Scope:** whole system or a slice? If a slice, what outside depends on it, and is breaking those consumers acceptable?
2. **Build and test locally:** can this environment restore, build and run tests, and how long does CI take?
3. **Bespoke build infrastructure:** an internal package feed, code generator or build wrapper, and where it is documented.
4. **Prior attempts:** who tried before, and what went wrong?
5. **Off limits:** what may not change in this pass?

The command's reasoning is that the most expensive modernization mistakes are things someone who knows the system answers in seconds.